**A ready-made starting point for a role in Claude Cowork**

Someone working in sales, marketing, legal, finance, product management or customer support does not have to begin from nothing in Claude Cowork. Packaged sets of skills already exist for these roles and for others, and they can be used as-is or shaped to fit a team. These are the plugins that Anthropic builds, maintains and publishes. Building a plugin of one's own remains an option as well.